Rules 7 and 9 of the Data Integrity Rules in the S&P Global tear-sheet skill (partner-built plugin, anthropics/financial-services on GitHub) keep returned data from being dropped. Rule 7 says a deal value returned by the M&A tools must appear in the output, and "Undisclosed" is used only when the tools genuinely return no value. Rule 9 says that when the tools return both trailing and forward (NTM, next twelve months) multiples, both must appear, since forward multiples are the primary valuation reference for equity research, IB/M&A and corp dev audiences.